**`policyHelper` and the Claude Desktop policy**

A `policyHelper` can supply a device's Claude Code managed settings through what it returns. Claude Code never merges the policy values from Claude Desktop with that output. To get the Claude Desktop policy's limits applied, add the limits named in the Code session message or the `main.log` warning to what the helper returns. The change reaches beyond Claude Desktop: everything the helper returns also applies to Claude Code in the terminal and in IDEs on the device.